**Environment variables for the Python webhook service**

*I'm writing the deployment config for a small Python service that gets a webhook and wakes our Claude Managed Agents self-hosted worker. What do I set, and where does the signing key go in code?*

Set three variables. `ANTHROPIC_ENVIRONMENT_KEY` holds the environment key, which you generate in the Console on the environment page. `ANTHROPIC_ENVIRONMENT_ID` holds the `env_...` ID. `ANTHROPIC_WEBHOOK_SIGNING_KEY` holds the signing key, and your code doesn't need to mention it: the client reads it from the environment for `client.beta.webhooks.unwrap()`, the call that verifies a delivery.

```python
import os
import anthropic

environment_key = os.environ["ANTHROPIC_ENVIRONMENT_KEY"]
environment_id = os.environ["ANTHROPIC_ENVIRONMENT_ID"]
client = anthropic.AsyncAnthropic(auth_token=environment_key)
```

Note that the client is the async one and that the environment key is passed as `auth_token`.